**Resuming a session whose process has exited**

A Claude Code background session does not become unreachable when its process ends. Its conversation is saved, so replying to it or pressing `Enter` on its row starts it again from that saved history, and peeking at the row still works in the meantime. Agent view, the research-preview session list behind `claude agents`, flags sessions in this condition with a small dot icon, `∙`.